`total_tokens` on `SDKContextUsage`, the structured `/context` report exported by TypeScript Agent SDK v0.3.232 and later, is Claude Code's estimate of the tokens in use. The value is not clamped to the window, so it can be larger than `raw_max_tokens`, the window it is measured against. Its companion `percentage` expresses `total_tokens` as a rounded percentage of `raw_max_tokens` and can go above 100 when the session is over the limit.

```typescript
// usage is an SDKContextUsage
const isOver = usage.total_tokens > usage.raw_max_tokens;
```